No traffic has flowed yet for a city parks department's reservation agent, because the bootstrap step can't log in. The developer wonders whether this is some tunnel-only kind of credential problem that needs its own playbook.

Mostly it isn't. MCP tunnels on Claude Platform (research preview) include a setup component, which runs as a Helm Job or as the Compose `setup` service. It authenticates to the Tunnels API by exchanging an OIDC JWT through your federation rule. A failed exchange therefore has the same failure modes as in Workload Identity Federation: subject, audience, issuer, JWKS and lifetime. The developer works through those five with the "Troubleshoot a failed exchange" guidance in the Workload Identity Federation reference.

Two causes are particular to tunnels: the Helm chart's default audience not matching the rule's audience, and a `403` from the Tunnels API after the exchange succeeds.